OAuth 2.1 Section 5.3.1 says the `scope` attribute in `WWW-Authenticate` indicates "the required scope of the access token for accessing the requested resource." SEP-2207, a Model Context Protocol (MCP) proposal created on 2026-02-04, relies on that definition to explain why it does not require `offline_access` in an MCP server's 401 response. The scope represents a client's desire for long-lived access, not something the resource requires, so including it would be semantically incorrect. SEP-2207 is a Final historical record, and the current MCP specification is authoritative.